**`~~knowledge base` in the productivity plugin**

`~~knowledge base` is the placeholder that the productivity plugin in anthropics/knowledge-work-plugins uses for its knowledge base category, standing for whichever tool of that kind the user connects. A Notion server is included with the plugin for this category. The plugin's CONNECTORS.md lists three further products as other options: Confluence, Guru and Coda.